Two cousins, one a nurse in Ohio and the other an architect living abroad, have been comparing how they organize their charitable giving. The nurse mentioned checking on donations through Claude, and the architect asked what it takes to do the same.

The plugin in question is Daffy MCP, which lets people check their Daffy fund, donations and charities from Claude. Daffy is a donor-advised fund, one account for a person's giving. Its Claude marketplace listing sets out two conditions. A Daffy account is needed, and the listing points to daffy.org for it. The plugin is also described as "Available to Daffy members in the US." The nurse, a Daffy member in the US, meets both conditions and can add it to Claude. The stated availability does not extend to the architect's situation outside the US.